A plugin agent doing security or critical work is given red, and one doing creative or generation work is given magenta. Validation and caution call for yellow, success-oriented tasks for green, and review or analysis for either cyan or blue, as with `color: blue` on the sample `code-reviewer` agent. This mapping for the agent's `color` field appears as Color Guidelines in the component schemas of Anthropic's create-cowork-plugin skill (anthropics/knowledge-work-plugins).